**Good fits for the Claude Cookbook compiled-rules moderation pattern**

The compiled-rules pattern from the Claude Cookbook guide "Content policy enforcement with Claude" has Claude turn written policy into deterministic JSON rules that a model-free engine enforces. It fits well under these conditions: the policy belongs to you and changes often; verdicts have to be explained to submitters or auditors; the same content is checked again across placements or policy versions; and the people who own the policy aren't engineers.